The `tabular-review` skill belongs to the `corporate-legal` plugin in Anthropic's `anthropics/claude-for-legal` GitHub repository. It produces a review table laid out with one row per document and one column per data point, and it cites every cell to its source. The skill was built for M&A diligence, for example checking a set of target contracts for change-of-control, assignment and MAC (material adverse change) clauses. It also works for any other batch review that should end in a spreadsheet, such as a vendor contract audit or a lease portfolio review.